**When the orchestrator queues more subtasks than allowed**

Excess subtasks are neither run nor silently lost in Anthropic's Python orchestration-mode example for the Claude API, where `claude-opus-5-6` delegates to subagents through a custom Workflow tool. The list is cut to its first entries, and a note prepended to the tool result states how many were skipped and asks for a follow-up Workflow call. Queue size and parallelism are controlled independently, which lets a large backlog be planned without launching everything at once. The per-call queue bound is `MAX_TOTAL_SUBTASKS`; the bound on simultaneous subagents is `MAX_CONCURRENT`. Both are applied in `run_workflow`.

```python
subtasks = all_subtasks[:MAX_TOTAL_SUBTASKS]
dropped = len(all_subtasks) - len(subtasks)

with concurrent.futures.ThreadPoolExecutor(max_workers=MAX_CONCURRENT) as pool:
    results = list(pool.map(run_one, subtasks))
```